`has_more` alone cannot identify which pagination scheme a Claude API endpoint uses. The boolean is part of the `after_id`/`before_id` scheme, where it is returned with `first_id` and `last_id`. It also appears next to `next_page` on some endpoints of the `page` scheme, which most Claude Managed Agents (beta) list endpoints follow. Since the fields vary by endpoint, the endpoint's reference page is the place to confirm them.